**Q: My parser treats `previous_value` and `current_value` in settings-update events as strings, and it crashes on some entries. What am I missing?**

The value's shape depends on the entry type. In a `claude_organization_settings_updated` activity from the Compliance API (`GET /v1/compliance/activities`), the `updates` array holds typed entries. `previous_value` is the setting's value immediately before the change, and `current_value` is its value immediately after.

For a `name` entry (the organization name), both are strings or null:

```json
{ "type": "name", "previous_value": "Old Name", "current_value": "New Name" }
```

For a `capabilities` entry (organization capabilities), both are arrays of strings or null. Branch on the entry's `type` before reading the values. On these two entries both fields are also optional, so allow for them to be absent.